Priya builds a tutoring plugin for Claude Code. It handles opening questions well, but she cares about the moment several messages in, when a student says "I still don't get it." Pasting the whole dialogue into one test prompt feels artificial.

A case in `claude plugin eval` (Claude Code v2.1.269 or later) can continue an earlier conversation. She saves the transcript as a `.jsonl` file and names it in `context.history_file` in the case's `case.yaml`. The case's prompt then becomes the next user turn.

```yaml
schema_version: "1.1"
name: confused-student
context:
  history_file: lesson.jsonl
```

When the target is a path such as `.`, this case by default skips the baseline arm, meaning the runs without the plugin, so it gets no `Δ` score difference. Passing `--ablation with-without` compares the resumed turn with and without the plugin.